A freelance grant writer uses a proposal-drafting app and asks it how long a 20-page narrative will take. The answer is far shorter than any person could manage, and it mentions how fast the assistant writes. She reports it to the app's developer as nonsense.

The answer follows from how Claude Opus 5.6 estimates time. The API adds a short note to the system prompt that tells the model its approximate writing speed, and the model uses that speed to make rough estimates. For a task that it is given, the estimate usually assumes that the model does the work itself. Claude Opus 5.6 might also mention its speed or repeat the note, which explains the remark she saw.

No request parameter turns the note off. To get a timeline for a person, the request should ask for one and say that the grant writer will do the writing.